"First we'd need to..." is the opening that disqualifies an AI use case as a quick win at a portfolio company. The phrase is a warning sign when it begins the answer to the question of whether the idea can be piloted in 30 days, with a single team, a single workflow and off-the-shelf tools. Anthropic's `ai-readiness` skill, in the private-equity plugin of the anthropics/financial-services repository, sets this rule.